Claude Startups was launched by Anthropic earlier in 2026, ahead of the expansion announced on October 6, 2026. In that first phase, members of the program for founders building on Claude received Claude credits and tools, a connection to a community of builders, and access to ecosystem news and product features. According to Anthropic, many fast-growing AI-native companies had joined by the time of the expansion.